**Q: How much quality am I allowed to lose when making a Claude-powered app faster? I thought the rule was always "stay within noise of baseline."**

That's the usual test in an eval hill-climb loop, but a latency goal overrides it. If a quality bar was set for the latency optimization, that bar decides whether a faster configuration is acceptable. The bar and "within noise of baseline" coincide only when no bar was given.

Two other parts of the latency optimization carry over into the loop. The tasks it set aside stay set aside, and its final re-run still has to be done, even when the last improvements came from hill-climb rounds on prompt text.